Reconnect behavior in Zoom Cobrowse can be affected by third-party cookie and privacy settings. Two firmer conditions apply too: Zoom domains have to be permitted by the CSP (Content Security Policy) and CORS (Cross-Origin Resource Sharing) configuration, and anything beyond loopback or local development needs HTTPS. The Zoom plugin's Cobrowse 5-Minute Preflight Runbook groups all three under "Confirm Browser and Security Constraints."